The `anthropic_beta_vault` resource of the Anthropic Terraform provider (public beta) accepts three optional arguments alongside its required `display_name`. `betas` is a List of String, `deletion_protection` is a Boolean, and `metadata` is a Map of String. The resource itself manages a vault, where credentials are stored for agents to use during sessions.